Receiving raw audio from a Zoom meeting takes one more step once `StartRawRecording()` has succeeded: a subscription. The partner-built Zoom plugin's Linux transcription bot guide for Claude passes its own audio-handling class, `TranscriptionAudioDelegate`, to the `subscribe` method of an audio helper:

```cpp
SDKError audio_err = audio_helper->subscribe(new TranscriptionAudioDelegate());
```

A null helper makes the bot log "[ERROR] Failed to get audio helper" and return without subscribing. The Meeting SDK function that supplies `audio_helper` is `GetAudioRawdataHelper()`.